Suppose a team would ship a new Claude API prompt for a 5-point gain, but its eval carries about ±14 points of noise. A gain of that size is below what the eval can resolve. The same trouble appears if only 10 points separate the baseline from the ceiling, a gap known as headroom. Both tests compare a target with the noise floor, the half-width of the paired-difference 95% confidence interval. When that floor is larger than the headroom or the smallest shippable improvement, more signal is required.